**Briefing: Ben Vincent's view of automation at Brainlabs**

**Who he is.** Ben Vincent is CTO of Brainlabs, a media agency of roughly 1,000 strategists, media planners, data scientists and creative leads. He is quoted throughout Anthropic's case study of the agency's adoption of Claude Cowork, which Brainlabs treated as the foundation, with employee-written skills as the layer on top.

**His working rule.** Vincent holds that anything done more than three times is something to try to automate. He described the aim of the rollout as "automating all the mundane tasks so employees can do the more strategic things."

**How he uses Cowork himself.** His personal use centers on ideas. Vincent said he has many random ideas and never the time to explore them, so Cowork serves as his ideation tool. "Now I can write the idea down in Cowork, and Claude will go investigate, build me a document, and I have all the information I need," he explained.

**Where he expects it to lead.** Vincent did not treat the agency's setup of Cowork, skills and Managed Agents (which at Brainlabs run inside Notion and trigger Claude when work changes state) as finished. To him it was a starting base, and he expected things to go far beyond where they stood. His prediction was: "We're going to have a bunch of agents hosted in a variety of places, which will expand our team's capabilities for the deep strategic work that grows our clients' businesses." This is Vincent's forecast about Brainlabs's future, made when the library held roughly 400 skills and was still growing.